# Decision guide: stop or continue workflow runs after an interrupt

You interrupted a Claude Managed Agents (beta) session whose agent had started workflow runs, the multi-thread executions of a dynamic workflow. The runs are still open, and what to send next depends on what you want from them.

**Doing nothing is a poor default.** The runs might be paused or still running, with no clear sign in their events. A paused run's lifetime might continue to elapse, which can end it with `timeout_error`.

**If you want the work to finish,** send a `user.message` that asks the agent to continue its runs. After an interrupt they might not move until this message arrives.

**If you want the work abandoned,** send a `user.message` that asks the agent to stop its runs. Each one that is stopped finishes with `result.type: "stopped"`.

**Before either message, check the session's idle reason.** With `budget_reached`, raise or remove the budget, because the message gets a 400 until then. With `requires_action`, answer the waiting tool calls first, as the message gets a 400 here too, although with async tools it is usually accepted.

**If a run has already ended and you only need its outcome,** watch for `workflow_run.status_ended`, which is still sent for runs that end after the interrupt. The agent might never take its turn on the ending notice. Read `result` yourself when your code can use it as is, or send a `user.message` when you want the agent to respond to it.